**Design note: header or body for a user profile ID across cloud platforms**

A service that calls Claude through several clouds needs a rule for where each request carries the user profile ID, the value that attributes the request to an end customer.

**Header platforms.** Most paths use `anthropic-user-profile-id`. On Claude Platform on AWS and Claude Models on Google Cloud (Anthropic managed), the SDK's user profile argument fills it in. Claude Models on Google Cloud (Google managed) also takes the header, not a body field, and the latest SDK client sends it when given the ID in that argument.

**Header, with a precondition.** Claude in Microsoft Foundry deployments hosted on Anthropic use the same header once the organization holding the Foundry resource is linked. Enabling it earlier means that IDs of profiles from your Claude API organization produce a `400`. Azure-hosted deployments should send no IDs until you have contacted your Anthropic account team.

**Body platform.** Amazon Bedrock reads a `user_profile_id` field and ignores the header. Earlier SDK versions on `bedrock-runtime` need the field added by hand:

| SDK | Option |
|---|---|
| Default name | `extra_body` |
| Ruby | `request_options: {extra_body: {...}}` |
| TypeScript | `body` |
| PHP | `extraBodyParams` |
| Java | `.putAdditionalBodyProperty()` |
| Go | `option.WithJSONSet()` |
| C# | `MessageCreateParams.FromRawUnchecked()` |
| Rust | `.extra_field()` |

Preserve the remaining fields, because `model`, and `stream: true` when streaming, determine the URL the SDK builds. TypeScript and C# overwrite the whole body through their option, so pass the complete request there.